Hana's JavaScript MCP server already depends on a `1.x` release of `@modelcontextprotocol/sdk`. She wants one of its tools to show a clickable view inside Claude, and she hesitates at the terminal, unsure which version of the UI package goes with the SDK she has.

The package she needs is the MCP Apps SDK, which adds MCP Apps (interactive UI rendered in a Claude conversation) to an MCP server. Its `1.x` line is the one that pairs with the `1.x` MCP SDK, so she pins that major version from her project folder and then lists what was installed:

```bash
npm install @modelcontextprotocol/ext-apps@^1
npm ls --depth=0
```

The second command confirms the install by showing `@modelcontextprotocol/ext-apps` beside `@modelcontextprotocol/sdk`. The MCP Apps quickstart in the Claude docs was verified with `@modelcontextprotocol/ext-apps@1.7.5`, and its listing shows that version next to `@modelcontextprotocol/sdk@1.30.1` and `zod@4.6.5`.